**Q: I'm new to the Claude Enterprise analytics API. My token usage report shows a single total per day. What can I split it by?**

One total per time bucket is the default, because the legacy `GET /v1/organizations/analytics/usage_report` endpoint applies no grouping unless you ask for it. Add `group_by[]` with one or more of these nine dimensions:

- `model`
- `product`
- `context_window`
- `inference_geo`
- `speed`
- `rbac_group_id`
- `slack_channel_id`
- `claude_tag_category`
- `claude_tag_user_id`

The last two concern Claude Tag, which is Claude in Slack. This request breaks each day out by product and model:

```
GET /v1/organizations/analytics/usage_report?starting_at=2026-03-01T00:00:00Z&group_by[]=product&group_by[]=model
```

Each bucket reports at most its top 100 groups, so a dimension with many distinct values may be incomplete.